**Python snippet for a "Verify with Anthropic" button?**

*Hi all! I'm adding a button so a customer can connect their Anthropic organization to the user profile we made for them. What does the backend call look like with the `anthropic` Python SDK?*

Call `user_profiles.action_urls.create` with the profile ID and an `enroll_end_user` action, then read the Verification Portal link from `.url`:

```python
client = anthropic.Anthropic()

action_url = client.user_profiles.action_urls.create(
    "uprof_011CZkZCu8hGbp5mYRQgUmz9",
    action={"type": "enroll_end_user"},
)

print(action_url.url)
```

Swap in your customer's user profile ID. The link lasts about an hour, so running this on the button click is the right timing. On Claude Platform on AWS, the Python call is `client.beta.user_profiles.create_enrollment_url()` instead.